Priya manages a platform team, and every second Friday she scrolls through tickets and chat threads to assemble notes for the retrospective. Then someone asks her what the incoming on-call engineer should know, and she starts over.

Claude Cowork can draft both documents. Given a closed sprint cycle and the team's chat channels, it writes a sprint retro covering what shipped, what slipped and which themes are worth discussing. It also writes a separate on-call handoff with what the next rotation needs to know. Claude Academy presents this as a 10-minute engineering use case.

Priya connects her tracker and chat tool (Linear and Slack in Claude Academy's example), points Cowork at a working folder with her retro template, and asks for the retro and the handoff as two documents. Claude writes both back to that folder.